The IT manager of a translation bureau has two complaints on his desk. The finance lead wants staff kept off the top effort settings, and translators find the model's name in the menu unhelpful.

Both are attributes of an `inferenceModels` entry in Claude Desktop on 3P. `maxEffort` sets the highest effort level offered for that model and takes `low`, `medium`, `high`, `xhigh` or `max`. Claude Desktop hides higher levels and never requests them. An unrecognized value means low, so a typo caps the model at that level. `labelOverride` sets the name shown in the model picker; left blank, the name is auto-formatted from the ID.

```json
[{"name": "claude-opus-4-8", "maxEffort": "high", "labelOverride": "Long documents"}]
```

Translators see "Long documents" in the picker, with no effort level above `high` on offer.